Listings on a handmade-crafts marketplace are translated by a Claude API integration that keeps the translated text and throws the rest of each response away. When the team decides to trim spend, nobody can say how often the cache hits or how input compares with output.

Every response carries a `usage` object, and recording it per request is a small change in the Python client code:

```python
logger.info("claude usage: %s", response.usage)
```

This logging counts as a free win, a change that costs no output quality, so it goes into the cost plan as a diff of its own. The profiling does not wait for it. Until logs exist, the team estimates from the request-building code: system prompt and tool schema size, inlined reference material, `max_tokens`, model and effort, and any `cache_control` breakpoints. Once a representative day has been logged, measurements can replace those estimates.